**Q: As far as I remember, Anthropic's Rate Limits API is read-only and changes have to go through the Console. Still true?**

No, it writes as well as reads. The Rate Limits API on Claude Platform exposes the same information as the Rate limits page in the Claude Console (`platform.claude.com/spending/rate-limits`), meaning the limits configured for your organization and for its workspaces. Beyond reading, it can set a workspace's rate limits and clear them again.

That lets the automation that provisions your workspaces own each workspace's limits, with nobody editing values by hand in the Console. The write operations described here target workspace limits. All of these endpoints belong to the Admin API, so the calling code needs Admin API credentials, and a key scoped to a single workspace won't work.